**The fix is in; can agents use the grant now?**

Not yet. After repairing whatever made a test step fail, pause for 5 minutes, open fresh sessions, and repeat all the steps, including those that passed earlier. There is no shortcut through the Claude Managed Agents validation endpoint for OAuth credentials, which returns `400` for this credential type because it can't test it. These rules govern checking a `wag` credential, the vault credential behind workload authorization grants (beta) in self-hosted Claude Managed Agents.